One URL, two audiences: a solar-installation quoting tool on Claude Managed Agents should tell the sales rep when a session goes idle, and wake an engineer when a stored vault credential fails to refresh. The developer wonders how one handler tells the messages apart.

Each Managed Agents webhook event names its kind in `event.data.type`, and the handler switches on it. In Python, after `client.beta.webhooks.unwrap()` has verified the delivery and returned `event`:

```python
data = event.data
match data.type:
    case "session.status_idled":
        session = client.beta.sessions.retrieve(data.session_id)
        notify_user(session)
    case "vault_credential.refresh_failed":
        alert_oncall(data.vault_credential_id)
```

`notify_user` and `alert_oncall` are the tool's own functions. The session is retrieved because payloads hold only the type and resource IDs, while the alert needs just `data.vault_credential_id`. The endpoint must be subscribed to both types in the Console, or the missing one never arrives.